**Q: I found a plugin called Document Skills in the Claude marketplace, and it's labeled "Verified." What does that label actually mean?**

The label is the plugin's developer tier. Document Skills is listed in the Claude plugin marketplace on claude.com with the developer tier "Verified," and the marketplace explains the term this way: "Verified plugins come from developers whose identity Anthropic has verified." So the statement behind the label is about who made the plugin. Anthropic has confirmed the identity of the developer that published Document Skills, and that identity check is what the Verified tier on the listing refers to.